# Worked Example: From One Offer to a Daily Routine in Claude Cowork

A recruiter hiring a Senior PM for Growth follows Claude Academy's "Offer process" use case, a 10-minute HR workflow for Claude Cowork. After one run she has a candidate email, filled-in offer fields, and an HTML deck to screenshare. She now wants the same package for every future finalist.

**Saving it as a skill.** She tells Claude her rules for the task, including her email tone and branded deck layout, and then sends:

```
Make what we've done in this task so far into a skill called /offer-package.
```

She reviews the resulting skill and saves it, a step that is needed only if Claude hasn't saved it already.

**Scheduling it.** A scheduled task can be created by opening Scheduled in the sidebar or by asking Claude. She asks:

```
Set up a scheduled task for weekdays at 9am: check the hiring folder for candidates who moved to Offer overnight, run /offer-package for each, and write the email draft, filled offer, and HTML deck to Hiring/<role>/offers.
```

Her hiring folder lives on her own computer. For Claude to reach it during the run, she keeps the machine on and awake with the Claude desktop app open. Each weekday the package is then ready before she opens the folder.

**Sharing it.** The skill now holds her offer template, email tone, and deck layout. She shares `/offer-package` with teammates so that every recruiter and hiring manager turns out offer materials of the same quality, and candidates have a consistent experience whichever team closes them.